**Q: First step for a Claude for Manufacturing skill that needs the plant profile or a rate?**

The plugin's `shared/replies.md` tells every such skill to run this command first:

```
python3 -I <this skill's folder>/../../shared/scripts/plant_setup.py find
```

It must be run from the task's own folder. The script refuses to run from inside the plugin's folder. Before anything else, the skill then does the `setup_page_first` step that `find` gives it. That step lists the user's artifacts and brings the plant's private memory pages, such as `Plant setup: <company>` and `Plant rates: <company>`, into the task. After that, the skill reads the plant profile at `profile_path` and any rate at `rates_path`.